The token storage table in the Zoom plugin's Zoom Apps security guide (anthropics/knowledge-work-plugins) matches four server-side options for OAuth tokens to four kinds of setup:

| Storage | When to use | Security |
|---|---|---|
| Redis | Multi-instance servers, production | Fast, TTL support, scalable |
| Encrypted session | Single server, simple apps | Tied to server process |
| Firestore/DynamoDB | Serverless (Firebase/Lambda) | Persistent, managed |
| Database (encrypted) | Complex apps with user accounts | Full control, encrypted at rest |